**My Claude Tag Bundle Domain update returned a 400. How do I find out which problem it hit?**

Read `error.details.error_code` in the response body. That is where the Claude API's beta Update Bundle Domain endpoint, which changes a Bundle's network rule, puts its own error codes. Seven of them come with HTTP status 400:

- `bundle_attachment_not_supported`
- `bundle_on_call`
- `cmek_not_ruled_out`
- `cmek_operation_unsupported`
- `credential_host_restricted`
- `domain_limit_exceeded`
- `domain_read_only`

With several codes sharing one status, the status number alone won't tell you which case occurred. Your handler also needs a fallback branch, because the endpoint can return the general HTTP errors of the Claude API in addition to these specific codes.